**`"is_error": true` on a `tool_result` block**

Setting `"is_error": true` marks a `tool_result` block in the Claude Messages API as the report of a failure. A `tool_result` is the block, sent in a `user` message, that answers one of Claude's `tool_use` requests. When a client tool (one your own code runs) throws during execution, put the error message in `content` and add the flag. The `tool_use_id` matches the `id` of the call that failed.

```json
{
  "role": "user",
  "content": [
    {
      "type": "tool_result",
      "tool_use_id": "toolu_01A09q90qw90lq917835lq9",
      "content": "ConnectionError: the weather service API is not available (HTTP 500)",
      "is_error": true
    }
  ]
}
```